**Which Java SDK release added which model, July to September 2026**

A Java developer checking whether an installed Anthropic Java SDK release came before or after a model's addition can compare two version numbers. The release of 2026-09-01, numbered 2.60.0, brought support for a pair of models, `claude-fable-5-1` and `claude-mythos-5-1`. The earlier release of 2026-07-24, numbered 2.52.0, was the one that added `claude-opus-5`.